**Repeating a key press up to 100 times**

A single computer key action in the Claude beta Messages API can repeat a press between 1 and 100 times, and presses once when `repeat` is left out. This input presses Down five times:

```json
{"text": "Down", "repeat": 5}
```

Here `text` names the key or key-combination. The shape is `BetaComputerKeyInput`, which serves as the `input` of a `tool_use` block whose `toolset_name` is `"computer"` and whose `name` is `"key"`. That block type is `BetaComputerKeyToolUseBlock`.